# Knowing when Claude Code is waiting for you

Hooks in Claude Code are shell commands that you define and that Claude Code runs at fixed points in its lifecycle. The `Notification` event is the point at which Claude waits for input or permission. Its `matcher` field selects a notification type, and an empty matcher fires on all of them. Four types concern the moments when work stops or ends.

`permission_prompt` covers approvals. It fires when Claude needs you to approve a tool use or a sandboxed command's network request and the prompt has waited about six seconds. Claude Code times this type differently in a terminal than in hosts that answer permission requests through the Agent SDK, such as Claude Desktop and the VS Code extension. In terminal sessions, the network-request case needs Claude Code v2.1.246 or later.

`idle_prompt` waits longer. In a terminal or background session, it fires when Claude finished responding about 60 seconds ago and you haven't typed since.

The other two types follow background sessions. `agent_completed` reports that a background session finished or failed, and it fires only while agent view is open. `agent_needs_input` fires when a background session starts waiting on your input while agent view is open. It has two further triggers in terminal sessions, each after about six seconds without typing: an agent team teammate's terminal setup question (v2.1.248 or later) and auto mode's notice about classifier request charges.

This entry in `~/.claude/settings.json` alerts a Linux user only about pending approvals:

```json
{
  "hooks": {
    "Notification": [
      {
        "matcher": "permission_prompt",
        "hooks": [
          {
            "type": "command",
            "command": "notify-send 'Claude Code' 'Claude Code needs your attention'"
          }
        ]
      }
    ]
  }
}
```